**Scores in hillclimb's state.json: do they go under the variant or under the test case?**

Under the test case. In the hillclimb state schema (v2), `state.json` is the file an adapter hands to the renderer that builds `report.html`. Each row of the eval set is an `Example`, and its required `results` field maps every variant id to a `RepResult[]`, one entry per rep (a repeated run of that case). A variant's array is allowed to be empty.

```json
{
  "id": "case-07",
  "prompt": "Convert 12 miles to kilometers.",
  "results": {
    "baseline": [
      { "scores": { "correct": 0 } },
      { "scores": { "correct": 1 } }
    ],
    "v1": []
  }
}
```

Here `baseline` has two reps and `v1` has none. The report computes its aggregates from these rows at render time.